Two quality testers at an interactive-fiction publisher want to look through Claude conversation logs in the company's S3 bucket, and an engineer is about to add them to the bucket policy. With Enterprise Frontier Safeguards (EFS), nothing that the Terraform file creates needs to change. The permissions go in the testers' own IAM policies:

- `s3:GetObject` under `transcripts/` and the review folders (`review-cases/`, `review-responses/`, `review-summaries/`, `review-notices/`).
- `s3:ListBucket`, limited to those folders by an `s3:prefix` condition.
- `kms:Decrypt` on the bucket's key.

Reading a file's earlier versions adds `s3:GetObjectVersion` and `s3:ListBucketVersions`, with the same limits. The testers should get no S3 grant on any other folder, because the same KMS key also encrypts the files of retained data.